**`ANTHROPIC_API_KEY`, `ANTHROPIC_AUTH_TOKEN` and `ANTHROPIC_BASE_URL` for Java clients**

These three environment variables configure an Anthropic Java SDK client that is built with `fromEnv()`. Each one has a twin system property and a twin builder method.

- `ANTHROPIC_API_KEY` matches `anthropic.apiKey` and `apiKey()`. It has no default.
- `ANTHROPIC_AUTH_TOKEN` matches `anthropic.authToken` and `authToken()`. It has no default either.
- `ANTHROPIC_BASE_URL` matches `anthropic.baseUrl` and `baseUrl()`, and falls back to `"https://api.anthropic.com"`.

The first two supply a credential, and the third sets the base URL for Claude API requests.

```java
AnthropicClient client = AnthropicOkHttpClient.fromEnv();
```